**I returned "Job started, still running" as my tool result, planning to send the real output afterward under the same `tool_use_id`. Isn't saying it's still running enough for the Claude API to keep the call open?**

It isn't. The wording of `content` has no bearing on whether a call stays open. A first `tool_result` without a `status` is a final result, so the call accepts no late results (outputs sent afterward for the same call). To make a custom tool call async, set `status: "running"` on its first result:

```json
{
  "type": "tool_result",
  "tool_use_id": "toolu_01",
  "content": "Started job 12. The tests are still running.",
  "status": "running"
}
```

Keep saying in `content` that the work is still running, and declare the wait tool in `tools`, which any request containing a running result needs.